**I'm on Windows. Do the inline commands in a Claude Code skill always go through bash?**

Not always. A skill's injected commands, written as `` !`command` `` or in ` ```! ` blocks, use the shell selected by the `shell` field in the `SKILL.md` frontmatter. It accepts two values, `bash` and `powershell`.

If you omit the field, the default is `bash`, except on Windows without Git Bash, where the default is `powershell`. You can also choose PowerShell explicitly:

```yaml
---
name: my-skill
shell: powershell
---
```

That setting has a condition attached: it runs the commands via PowerShell when the PowerShell tool is enabled in Claude Code.